**Decision guide: archive, delete or pause in beta Managed Agents (Anthropic TypeScript SDK)**

Cleanup code cannot assume that every Managed Agents object supports the same removal calls. The available method depends on the object.

**A deployment that should stop for now.** Call `client.beta.deployments.pause(deploymentID, { ...params })`, which is POST /v1/deployments/{deployment_id}/pause. The reverse is named `unpause` and posts to /v1/deployments/{deployment_id}/unpause. Each returns `BetaManagedAgentsDeployment`.

**A deployment you are finished with.** Choose `client.beta.deployments.archive(deploymentID, { ...params })`, POST /v1/deployments/{deployment_id}/archive, returning `BetaManagedAgentsDeployment`. A delete method is not part of the deployments namespace.

**A thread inside a session.** `client.beta.sessions.threads.archive(threadID, { ...params })` posts to /v1/sessions/{session_id}/threads/{thread_id}/archive and returns `BetaManagedAgentsSessionThread`. The other thread methods, `list` and `retrieve`, only read; there is no create, update or delete.

**A resource attached to a session.** Use `client.beta.sessions.resources.delete(resourceID, { ...params })`, a DELETE on /v1/sessions/{session_id}/resources/{resource_id} that returns `BetaManagedAgentsDeleteSessionResource`. Pass the resource ID first, not the session ID.

**A vault, the container for credentials.** Both options exist. `client.beta.vaults.archive(vaultID, { ...params })` is POST /v1/vaults/{vault_id}/archive and returns `BetaManagedAgentsVault`. `client.beta.vaults.delete(vaultID, { ...params })` is DELETE /v1/vaults/{vault_id} and returns `BetaManagedAgentsDeletedVault`.

**One credential in a vault.** Again there are two choices under `client.beta.vaults.credentials`, both led by `credentialID` rather than `vaultID`. `archive` posts to /v1/vaults/{vault_id}/credentials/{credential_id}/archive and returns `BetaManagedAgentsCredential`. `delete` sends DELETE to /v1/vaults/{vault_id}/credentials/{credential_id} and returns `BetaManagedAgentsDeletedCredential`.

| Object | archive | delete | pause |
|---|---|---|---|
| Deployment | yes | no | yes |
| Thread | yes | no | no |
| Session resource | no | yes | no |
| Vault | yes | yes | no |
| Credential | yes | yes | no |